"Where did this number come from?" is the question that the chief executive of a hotel group asks at every budget review. Her controller would like to use Claude for the monthly report, provided that he can still answer her for each figure.

The Claude Marketplace listing for Aleph, a plugin that connects Claude to live finance data, addresses both halves of his problem. It says that users can ask questions in plain language, build reports, run analysis and power automations across tools. It also says that this comes "with every output traceable back to the source". By the listing's account, then, the controller can put his question in ordinary words, have the report built from the group's finance data, and trace a figure in it back to its origin when the chief executive asks.